Daniel wants refusals to be helpful. His draft error page for blocked agent traffic repeats the requested URL and lists the team's internal mirror servers, on the assumption that only the team's own sessions will ever read it.

That assumption doesn't hold for a request hook in Claude Code's self-hosted Agent Proxy. The hook is the executable named `request` that blocks with exit 2, sending its standard error as a 403 body, or responds with exit 3, sending its standard output as the whole response. A block or an answer comes before any session is checked. Include only what you would give any client that can reach the proxy, so the mirror list stays out unless Daniel would show it to all of them. Escape any request text that goes into a response, such as the repeated URL.